Centralized security, monitoring and version management are the gains that come from consolidating legacy integrations, in the account given by Anthropic's Code Modernization Playbook. The legacy patterns in question are point-to-point integrations, which grow into tangled dependencies, and file transfer protocols, which struggle with real-time needs. The playbook says modern integration architectures bring both kinds together into managed API gateways, and it is those gateways that supply the three centralized capabilities.